A library cataloguing assistant on the Claude API gets failing grades on several books, and the librarian reviewing them sees only the grade, with no hint of which subject heading was wanted.

A results page beyond `report.html`, built for an eval hillclimb on Claude Platform (scored rounds of changes), puts two things beside each grade it shows: what the case expects and the grader's reasoning. Two limits apply. If the app under test can read the flow directory, the folder holding the page, expected answers stay off the page. And for a case in the test split, the held-out cases, the judge explanation is linked as a file and never embedded or quoted. The cataloguing assistant has no access to that folder, so its page lists expected headings, with reasoning inline for cases outside the test split.